**Q: Okay, so I built the thing, I've been emailing strangers about it, and I'm hearing nothing back. A friend mentioned the SuperMe plugin for Claude. Which part of it deals with my problem?**

Look at the `get-customers` skill. SuperMe's listing in the Claude marketplace says this skill is for when the user asks how to get customers, launch or grow. Among its example prompts is "nobody replies to my cold emails", which is your situation almost word for word. The description also gives "how do I get my first 10 customers" and "which channel should we test first". All three are offered as casual questions, so the skill is meant to apply to an offhand complaint as well as a carefully framed request.